Minutes Conversation Memory runs entirely on the user's machine and so needs the Minutes engine installed locally. The extension normally downloads it on first run. If the machine cannot reach the internet, or the platform has no published binary, the user installs it from https://useminutes.app. On macOS and Windows that means the free desktop app, which includes the engine and keeps it updated; on Linux it means the CLI. Until the engine is present, the extension still starts and lists its tools, and each tool reports what is missing.